**Annotated trace: three tool calls in one Claude Managed Agents session**

An inventory agent has three kinds of tools: the prebuilt toolset `agent_toolset_20260401`, an `mcp_toolset` for a connected MCP server, and a custom tool that checks stock in the developer's own system. The environment type is `cloud`.

**Call 1: `bash` counts the rows in a file.** Anthropic runs the command on the session's container, and the application does nothing. Had the environment been `self_hosted`, the developer's worker would have had to supply and run the file and bash tools.

**Call 2: a capability of the MCP server.** The agent can use it because `mcp_toolset` granted access to that server; grants are made one server at a time. Anthropic's orchestration layer carries out the call, so the application is again not the executor.

**Call 3: the stock check.** Custom tools are run by the developer, and here the application takes part:

1. The agent emits an `agent.custom_tool_use` event.
2. Before anything else, the application reads the event's `evaluated_permission` to learn whether the call is allowed.
3. If it is allowed, the application runs the stock check.
4. The application returns the outcome in a `user.custom_tool_result` event.

A handler that jumps from step 1 to step 3 has a bug, since it may execute a call that was not allowed. Step 2 is the gate, and the tool does not run unless the call passes it.